**"Only hooks from managed settings run here"**

*On my work machine, `/hooks` in Claude Code says `Only hooks from managed settings run here`, and my own hooks have vanished from the list. Are they just hidden?*

They are both unlisted and inactive. That message means your organization has set `allowManagedHooksOnly`. Under this setting, hooks in your user, project, and local settings files don't run, and the `/hooks` menu doesn't list them.

Since all three kinds of file are covered, moving a hook from the project's `.claude/settings.json` to your global `~/.claude/settings.json` won't make it run or appear while the setting is in place.